**I'm new to MCP and want to get involved in the auth discussions, but the meetings might land in the middle of my night. Where do I start, and is skipping calls a problem?**

Start on the MCP Contributors Discord. Join the `#auth-ig` channel, which is the home of the Model Context Protocol (MCP) Authorization Interest Group. Look for an existing thread on your topic and join it, or start one for it.

Skipping calls is fine. The group's calls are open, but attendance is optional, and asynchronous participation in Discord threads is valued equally with showing up live. You can follow a topic, give feedback and raise your own problems entirely in writing through `#auth-ig` threads.